A team lead named Hana has to pick a windowing toolkit before her group starts a Linux client for a video-based fitness studio. She wants to know which choices have worked examples and how much of the code they share.

The Zoom plugin's Video SDK Linux guide, in Anthropic's knowledge-work-plugins repository, notes that the Linux SDK has no Canvas API, so the application must render raw YUV420 frames itself. Among its rendering options are Qt, labelled recommended for cross-platform work, GTK with Cairo, and SDL2, labelled lightweight.

Whichever Hana chooses, the example renderer implements `IZoomVideoSDKRawDataPipeDelegate`, the interface that receives frames from a user's video pipe, and overrides the same two methods:

```cpp
void onRawDataFrameReceived(YUVRawDataI420* data) override
void onRawDataStatusChanged(RawDataStatus status) override
```

The first method receives each frame, and the second reports status changes. The toolkit-specific drawing code is what differs among the three examples.